Because an async tool call gets more than one result, it doesn't halt a conversation on the Claude Messages API. An ordinary call has a single result, and everything stops until that result arrives. With async tools, on select models such as Claude Sonnet 5.5, the time while the tool runs stays usable in three ways: Claude can call your other tools, it can tell the user what's happening, and it can answer the user's next message.